**Is time on Anthropic's hosted version a prerequisite before we try self-hosted Claude Managed Agents? Nobody here has used either one.**

No. Prior use of the Anthropic-hosted service isn't required, and the self-hosted version can be your first contact with the product once your Anthropic account team has granted access.

The working model is short enough to learn either way. Claude Managed Agents runs Claude as an autonomous agent, and your part has three steps. First you define an agent. Next you start a session. While the agent works, you and the agent exchange events. The core concepts worth reading up on before you begin are agents, environments, sessions, and events.